Getting credentials for the correct tunnel is a stage of the Claude Enterprise procedure for correcting an MCP tunnel domain or ID, and it can be skipped in two cases. The first is when only the domain was wrong. The second requires three conditions together: the install's connect token is on the correct tunnel's page, its certificate authority (CA) fingerprint is there and not revoked, and setup never passed with another tunnel's setup token. In either case, go directly to deploying the correct value.